# From goal to code: a lookup table for tracing Claude API calls in Go

Tracing work in a Go program that calls the Claude API lands in one of several places: OpenTelemetry's registration functions, the Anthropic Go SDK client, a single call, or a request built without the SDK. The table maps each goal to its place.

| Goal | Place | Code |
|---|---|---|
| Give a client a tracer provider | `anthropic.NewClient` | `option.WithTracerProvider(provider)` |
| Select the content mode of traces | `anthropic.NewClient` | `option.WithOpenTelemetryTracesContentMode(option.OpenTelemetryContentModeContent)` |
| Build an untraced client | `anthropic.NewClient` | `option.WithoutOpenTelemetry()` |
| Set a conversation ID for one call | A call such as `client.Messages.New` | `option.WithOpenTelemetryConversationID("conv_42")` |
| Send trace context with the SDK | Program setup | `otel.SetTextMapPropagator(propagation.TraceContext{})` |
| Send trace context from raw HTTP or another client | The request headers | `propagation.TraceContext{}.Inject(ctx, propagation.HeaderCarrier(req.Header))` |

In the second row, `option.OpenTelemetryContentModeContent` is one example of a content mode constant. The last two rows share a type: an SDK user registers `propagation.TraceContext{}`, while code without the SDK uses it to inject the active span's trace context into `req.Header`.

One goal depends on where the call is made instead of on an option. To connect Claude API spans to the application's own traces, make the SDK call inside an application span. The result is nested, with the API span inside the SDK span and the SDK span inside the application span.

Printing spans to the console draws on four OpenTelemetry packages. The tracer provider comes from `go.opentelemetry.io/otel/sdk/trace`, imported as `sdktrace`, and the console exporter comes from `go.opentelemetry.io/otel/exporters/stdout/stdouttrace`. The propagator lives in `go.opentelemetry.io/otel/propagation`, and `go.opentelemetry.io/otel` supplies the registration functions.